**Q: I run a service desk, and a colleague told me the ServiceNow connector for Claude only handles IT tickets. Is that right? I was hoping HR could use it too.**

Your colleague is mistaken. According to its Claude marketplace listing, the ServiceNow connector runs governed cross-departmental workflows and actions across IT, HR, Customer Service, Security, Risk "and more," so HR is named explicitly and the list is open-ended. The listing attaches one condition: everything it does happens while respecting your existing ServiceNow permissions and security controls. An HR user working through Claude therefore acts within the access that ServiceNow already grants that user.